**I'm adding a feature to the Claude for Healthcare plugin that needs to persist some files. Any reason not to drop them in the directory where the plugin is installed?**

Yes, and the plugin's conventions rule it out. The file `plugins/healthcare/CLAUDE.md` in Anthropic's anthropics/healthcare repository states: "Never write under the plugin install path (versioned cache, wiped on upgrade)." The install directory is a cache tied to a plugin version, so anything stored there is lost when the plugin is upgraded. Local data belongs in `~/.claude/data/healthcare/<component-name>/`, which is where the plugin's skills and bundled MCP servers write. Use the server's name as the component name, not the skill's. If `$CLAUDE_HEALTHCARE_DATA` is set, it replaces the parent directory, and your component appends its own name to it.